**Streaming system messages and the agent memory beta: C# SDK versions**

On 2026-07-02 the Anthropic C# SDK picked up a beta header for agent memory, `agent-memory-2026-07-22`, as the one feature of release 12.35.0. About a week before, on 2026-06-24, its client had been extended to handle an additional kind of streaming event. That event type is `system.message`, and release 12.31.0 added support for it.